A climbing gym ranks its class waitlist by membership tier, sign-up time and past no-shows. Claude Sonnet 5.5 returns the ranking through structured outputs, which make the response text JSON matching a schema. The owner wants fewer ordering mistakes without moving to the `xhigh` effort level.

With adaptive thinking on, one line at the end of the system prompt helps:

```text
Think the problem through before you answer.
```

Claude Sonnet 5.5 then thinks before answering more often. The payoff depends on effort, the control for how much the model thinks. At `high`, the line brings accuracy close to what the model reaches at `xhigh`, for a modest increase in output tokens. At `low` and `medium`, accuracy rises but doesn't reach the `high` level, and the increase in output tokens is larger. Under `between_tools` in a request without tools, the line has no effect.